**How to assemble a long CLAUDE-SECURITY-RESULTS.md**

These steps follow the report spec of the Claude Security plugin for Claude Code, which governs the markdown report that the Security Lead agent writes when a scan reaches delivery.

1. **Keep the findings in priority order.** They run by severity, then by confidence. An engineer who owns the code will stop reading partway down, so the most important findings go first.

2. **Check every location.** Each finding must cite a real `file:line`. The spec counts a wrong line as worse for the reader than a missed finding: while they chase the bad reference, they lose trust in everything else the report says.

3. **Strip control characters.** Only `\n` and `\t` are permitted. The report is read in a terminal, and there an escape sequence can rewrite what a human sees. When the scanned code really contains such a byte, describe it in words and do not copy it into the report.

4. **Split the writing when there are more than twenty findings.** One call carrying every finding can run past the model's output limit, and a Write call cut off at that limit is refused whole. The first Write holds four parts: the opening paragraph, Coverage, the first twenty findings and the What was verified section.

5. **Add the remainder with Edit, twenty at a time.** Insert each further batch above this heading:

```markdown
## What was verified
```

A scan that yields 55 findings thus takes one Write with the first twenty, one Edit with the next twenty and a second Edit with the last fifteen.